# Before and After: Request Values That Claude Opus 5.6 Treats Differently

A text search across a codebase finds several Claude Opus 5.5 values that need attention on Claude Opus 5.6.

| Search for | Result on Claude Opus 5.6 | Change |
|---|---|---|
| `computer_20251124` (Amazon Bedrock) | 400 error | Adopt `computer_toolset_20260801` and update the agent loop |
| `localhost:8080` as an MCP connector server name | 400 error, caused by the colon | Rename the server |
| `nullable` in a structured outputs or strict tool schema | 400 error | Remove or replace the keyword |
| `speed: "fast"` | Error when fast mode isn't available for the request | Check availability, then update the request |
| `output-300k-2026-03-24` | No effect | Keep batch output within the standard limit |

Three rows stand for a wider class of values.

The server name `localhost:8080` is only one rejected example. Short names composed of ASCII letters, digits, hyphens and underscores can stay. Any other name should be tested and renamed if the API refuses it.

Similarly, `nullable` represents most keywords that aren't part of JSON Schema. Acceptance on Claude Opus 5.5 proves nothing about Claude Opus 5.6, so review every schema for nonstandard keywords.

The last row fails indirectly. On Claude Opus 5.5 that beta header raises the output limit for batch requests. Claude Opus 5.6 offers no extended batch output, so the error comes from a `max_tokens` value above the standard limit. Search for each SDK's spelling: `maxTokens` in Java and PHP, and `MaxTokens` in C# and Go.

Where an edit alters the system prompt or tools, apply it in new conversations.